An operations analyst named Fatima wants failed MCP server checks posted to her team's alert channel, and she needs to know which details her template can count on. The MCP Inspector CLI writes an error envelope, one JSON line on stderr, at every non-zero exit, with its fields under the `error` key.

Two fields are always present: `code` and `message`. The `code` is a stable name for the failure, for example `usage`, `auth_required`, `unreachable`, `tool_is_error`, `no_app`, `schema_unportable` or the catch-all `error`, among others.

Three more appear only when known: `cause` (the underlying error, such as a DNS failure), `status` (the HTTP status) and `url`. Query-string secrets in a URL are redacted. Fatima's template should key on `code`, display `message`, and treat `cause`, `status` and `url` as optional.